**WorkspaceRateLimitValue: the items in `limits`**

In the Claude API's List Workspace Rate Limits response, each WorkspaceRateLimit entry has a `limits` array of WorkspaceRateLimitValue items. An item has four fields: `type`, `value`, `org_limit` and `source`. The `type` string names the limiter type, for example `requests_per_minute` or `input_tokens_per_minute_cache_aware`. The numbers in this sample are placeholders.

```json
{
  "org_limit": 0,
  "source": {"type": "workspace"},
  "type": "requests_per_minute",
  "value": 0
}
```